# Code review: a Claude Code managed-settings.json

An administrator submitted this file as the organization's managed settings, the policy that Claude Code applies on every developer's machine. The change description read: "Blocks all access to `.env` and `secrets/`."

```json
{
  "permissions": {
    "deny": [
      "Read(./.env)",
      "Read(./secrets/**)"
    ],
    "disableBypassPermissionsMode": "disable"
  },
  "allowManagedPermissionRulesOnly": true
}
```

**On the `deny` array.** The two entries are valid `Read` deny rules, but the description overstates what they do. With `Read` rules alone, programs such as scripts and MCP servers can still open the denied files. Please reword the description to say that the file adds two `Read` deny rules.

**On `disableBypassPermissionsMode`.** The placement and value are correct. The key belongs inside the `permissions` object, and the string `"disable"` turns off `bypassPermissions` mode.

**On `allowManagedPermissionRulesOnly`.** This one is also placed correctly, at the top level and outside `permissions`. Setting it to `true` limits which permission rules from user, project and local files and from `--allowedTools` apply.

**Follow-up on MCP.** Nothing in this file restricts MCP servers. To limit which MCP servers developers can run, set a managed MCP allowlist. If the organization also wants to supply its own servers to developers, managed MCP servers are deployed through `managed-mcp.json`, which works alongside any of the managed settings delivery mechanisms, or provided through the `managedMcpServers` key.

**Verdict.** The JSON needs no edits. Approve once the description is corrected.